When a compiler team's agent has started a long test run and has nothing left to do, it needs some way to say so. The team's first draft makes Claude call a polling tool over and over.

The Claude Messages API offers the wait tool, part of async tools, which let an application answer a slow call with `status: "running"` and deliver the outcome later. Its declaration has two fields, a `type` and a `name`, with no description or schema. It shares the `tools` array with custom tools:

```json
"tools": [
  {
    "name": "run_tests",
    "description": "Run the test suite of one package. A run takes minutes.",
    "input_schema": { "type": "object", "properties": { "package": { "type": "string" } }, "required": ["package"] }
  },
  { "type": "wait_20261101", "name": "wait" }
]
```

The application answers the `wait` call and does the waiting itself. Claude Opus 4.8 and newer models accept the tool, older ones return a 400 error, and the SDK's tool runner doesn't support it.